To pick out Claude Science desktop app conversations among Compliance API results, a Claude Enterprise reviewer starts with the local session endpoints, since the app runs on users' machines. Unlike Cowork and Claude Code, whose coverage is stable, this product is covered in beta. Each response names the originating product in `product_surface`, and the value to look for is `claude_science`.